Printing a Claude Opus 5.5 reply in Rust takes one call, `message.text()`, once the request to Amazon Bedrock's `bedrock-mantle` endpoint has been awaited. Both the client build and the request end in `?`. The request types are imported from `types::messages` in the `anthropic` crate, and the client builder lives in that crate's `platforms::bedrock_mantle` module under the name `ClientBuilder`.

```rust
use anthropic::{
    platforms::bedrock_mantle,
    types::messages::{MessageCreateParams, MessageParam},
};

let question = MessageParam::user("Hello, Claude");
let params = MessageCreateParams::new("anthropic.claude-opus-5-5", [question], 1024);

let client = bedrock_mantle::ClientBuilder::from_env()
    .region("us-east-1")
    .build()?;
let message = client.messages().create(params).await?;
println!("{}", message.text());
```